At a pet-boarding chain, a backend job starts an agent run for each booking inquiry, and a nightly task tidies up old runs. Starting runs works, but the tidy-up task is refused every time it tries to remove one.

The chain runs Claude Managed Agents sessions on Claude Platform on AWS, where AWS IAM controls access and each session operation has its own action under the `aws-external-anthropic` prefix:

- `CreateSession` starts a session (`POST /v1/sessions`).
- `UpdateSession` modifies one (`POST /v1/sessions/{id}`).
- `ArchiveSession` archives one (`POST /v1/sessions/{id}/archive`).
- `DeleteSession` deletes one (`DELETE /v1/sessions/{id}`).

Permission to create and update does not extend to archiving or deleting. The booking job keeps `CreateSession` and `UpdateSession`, and the nightly task's role gets `aws-external-anthropic:DeleteSession`. If the chain would rather archive old sessions than delete them, the task needs `aws-external-anthropic:ArchiveSession` instead.